**Building a plugin inventory for Claude Enterprise**

Taking stock of a Claude Enterprise organization's plugins can involve several reads: enumerating plugins or fetching one, walking its version history, pulling a specific version along with its files, and checking its installation settings and shares. Marketplaces can also be enumerated or fetched individually. All of these reads work with a Compliance Access Key (the Compliance API's credential) that holds `read:compliance_org_data`, provided the Compliance API is on. They are served by the Admin API's Plugins API.